**Fixing a blocked call to another Zoom user's resources**

Asking the user to turn on shared access permissions in their Zoom settings is the remedy when a Zoom app is refused access to resources belonging to someone other than its installer. The refusal is recognizable by its text, "authenticated user has not permitted access to the targeted resource", which means shared access was never granted. As documented in the API Architecture guide of the partner-built Zoom plugin, the Zoom API sends this message with `"code": 403`.